**`Model` has constants like an enum but is declared as a class. Accident or intent?**

*Noticed this while poking around the Anthropic Java SDK. `AnthropicBeta` is the same.*

It's intentional, and the reason is forward compatibility, which here means that an SDK version you installed earlier can cope with later changes to the Claude API. Java `enum` classes are not trivially forward compatible. If the API were updated to respond with a new enum value, a plain `enum` in the SDK could cause a runtime exception in your application.

For that reason, enum-like types such as `Model` and `AnthropicBeta` are open classes instead of closed `enum` types. You still get typed constants like `Model.CLAUDE_OPUS_5`, and the openness also lets you construct a value from any string through the `of(String)` factory method.